Because Claude Code activates skills automatically, without you typing a command, you may wonder how to tell that one was picked up for your request. Watch the terminal. When Claude matches what you asked to one of the available skills, the reusable instruction folders defined in `SKILL.md` files, the terminal shows that skill loading.